**Repeated context and a bill that must shrink**

A Claude API workload that sends the same context again and again can cost less with no change in output quality. The way to get there is to cache that repeated context, and Anthropic's cost and intelligence guide calls this its largest free win and recommends it for any workload on any model. The feature is prompt caching, whose documentation explains how to set it up, how long a cache lasts and how to diagnose it.